**No need to hunt for the wording**

Before leaving his old AI service, a sales manager searches his notes for the text he was supposed to send it, and he isn't sure how the answer gets into Claude afterward. His company's Team organization still has Claude's legacy memory experience, shown by **Memory** appearing in **Settings > Capabilities**.

Claude's memory import flow puts both parts on one screen. After he selects "Start import," the flow displays the recommended export prompt, which asks the other service to list everything it has stored about him, along with a text box. He runs the prompt in the previous AI provider, pastes the exported text into the box, and clicks "Add to memory" to submit it. This works on the web and in Claude Desktop. Because imports are experimental, Claude may not always incorporate the memories successfully.